**Support reply template: "My company isn't offered when I try to link Claude billing"**

*For support teams whose app uses Linked billing, the beta Claude Platform OAuth feature through which a customer's Claude organization pays for the app's usage.*

Hello,

The approval page on `auth.claude.com` belongs to Anthropic, and it lists only the Claude organizations of the account that your browser is signed in to. Three checks are worth making.

**1. Look at the account shown on the page.** It displays who is signed in and lets you switch, for example from a personal account to a work account. It may also ask you to sign in again even though you already are. We can't pick the account for you from our side.

**2. Confirm your role.** Approving our app requires the Admin or Billing role in the organization that you link. If you hold neither, please ask a colleague who does.

**3. Don't worry if no "Select an organization" screen appears.** The page skips it for anyone who belongs to just one Claude Platform organization. An organization with only a Claude subscription isn't counted. If you belong to several, you can see the screen even when only one of them can link, and the ones that can't link are listed there too.

*Internal notes for agents*

- Escalating to engineering to preselect the customer's work account won't help. The OpenID Connect parameters `prompt=select_account` and `login_hint` have no effect on which account the approval page uses.
- A customer who reports seeing an organization in the list that can't be linked is describing expected behavior for members of several Claude Platform organizations.
- Linked billing is in beta, so its behavior can change.